Noticing a case, investigating it and answering Anthropic all have to fit inside one week. The week is measured as 7 calendar days, and it runs from the moment recorded on the case, not from the day a reviewer first opens it. A case created on November 23 is therefore due by November 30. The field to compute from is the Safety Case's own `created_at` in the Safety Cases API (beta). One request reports the findings, and since it closes the Safety Case with no edits allowed later, it should carry the final conclusion.